When a project description takes the form "Use X to study Y in Z," or a single failed assumption would bring down the whole effort, too many choices may have been locked in. Caring more about HOW than WHAT and forcing a technique onto an application point the same way. The Parameter Fixation Strategy skill in Anthropic's bio-research plugin treats these four symptoms as the warning signs of an over-constrained project.